**Removing old Agent SDK transcripts from Redis**

Transcripts that the Claude Agent SDK for Python writes through its example Redis store are not aged out by the adapter, which sets no expiry. Two approaches handle expiry over time: Redis key expiration, or a scheduled job that sweeps the store's prefix. For an explicit removal, call the SDK's `delete_session_via_store()`, the only thing that triggers the adapter's `delete()`; that deletion also clears the subpath lists holding subagent entries, plus the index entries. This describes `RedisSessionStore`, the reference `SessionStore` implementation for Redis.